**Always allow**, when Claude asks to read another of your projects in Claude Code Projects (public beta), does more than approve one request. It turns on the target project's **Let Claude access this project from elsewhere** setting, and Claude in all your other projects can reach that project until you turn the setting off. The prompt appears after you name the project in the project conversation and say what you need, for example "Check my Payments API project for how it handles retries". This access is available on Pro, Max, and Ultra plans.